An operations engineer wants to fix a typo in the label of an encryption key that her company registered with Anthropic. Her draft script fetches the whole record and sends every field back, because she fears that anything left out will be wiped.

That round trip is unnecessary. The Claude API's beta Update External Key endpoint, `POST /v1/organizations/external_keys/{external_key_id}`, performs a partial update of an external key config, which is the organization's CMEK (customer-managed encryption key) record. Fields missing from the request body keep their current values, so she sends only the new label:

```bash
curl https://api.anthropic.com/v1/organizations/external_keys/$EXTERNAL_KEY_ID \
    -H 'Content-Type: application/json' \
    -H 'anthropic-version: 2026-10-21' \
    -H "Authorization: Bearer $ANTHROPIC_API_KEY" \
    -d '{"display_name": "prod-us-key"}'
```

Here `geo` and `provider_config` stay untouched. Those two fields also cannot be changed once any workspace references the config.